Six tabs are treated as essential in the spreadsheet that feeds the valuation stage of an equity research initiation report. Four hold the core financials: Revenue Model, Income Statement, Cash Flow Statement and Balance Sheet. A fifth, Scenarios, compares Bull, Base and Bear cases in a table, each case using different parameters. The sixth, DCF Inputs, readies the discounted cash flow inputs for Task 3 (Valuation Analysis). This Excel workbook is what Task 2 delivers in Anthropic's initiating-coverage skill, found in the financial-services GitHub repository.